A ratio of 3:1 to 2:1, wider than tall, is the recommended shape for a time-series chart. Comparison charts are not held to that range and may take a squarer form. The recommendation appears in the layout guidance of the data-visualization skill, one of the skills in the Data Analyst plugin that Anthropic keeps in the anthropics/knowledge-work-plugins repository on GitHub.